**Can a Google Cloud IAM role be limited to one Claude workspace?**

*On the first-party Claude API we scope each API key to a single workspace. I assumed that granting an IAM role on Claude Models on Google Cloud (Anthropic managed) works the same way for our Managed Agents workloads. Does it?*

No, that assumption doesn't carry over. On Claude Models on Google Cloud (Anthropic managed), where Claude Managed Agents is in beta, an IAM role applies to all the workspaces in the Google Cloud project. If one project holds three workspaces, a role you grant covers all three, and it does not confine the holder to the one you had in mind.

When two workloads have different trust levels, give each its own Google Cloud project, and split their vaults across those projects too.